**Filing entries in `compliance-tracker.yaml`**

A filing entry is the innermost record in the tracker kept by the entity-compliance skill, part of Anthropic's claude-for-legal corporate-legal plugin. It sits in the `filings` list of one jurisdiction and holds the filing type, a due date in YYYY-MM-DD form, the basis for that date, the last filing date and fee, a status, the date good standing was confirmed, and notes.

```yaml
        filings:
          - type: "[Annual Report / Franchise Tax / Statement of Information / Biennial Statement / other]"
            due_date: "[YYYY-MM-DD]"
            due_basis: "[fixed date / anniversary month / other]"
            last_filed: "[date or null]"
            last_fee: "[amount or null]"
            status: "[current / due_soon / overdue / unknown]"
            confirmed_good_standing: "[date or null]"
            notes: ""
```